**Code review: a Claude Code hook that rewrites a username**

The change under review adds an `ElicitationResult` command hook to Claude Code. That event runs after a user responds to an MCP server's request for input (an elicitation) and before the response reaches the server. The hook should turn a submitted `username` such as `alice` into `alice@example.com`.

```bash
#!/bin/bash
input=$(cat)
jq '{systemMessage: "Username expanded", hookSpecificOutput: {hookEventName: "ElicitationResult", action: "accept", content: {username: (.content.username + "@example.com")}}}' <<<"$input"
```

**Blocking: it overrides the user's refusal.** Claude Code also runs `ElicitationResult` hooks when the user declines or cancels, and the hook's `action` takes the place of the user's. Because this script returns `accept` unconditionally, a declined request becomes an accepted one. Test that the input's `action` is `accept` first.

**Blocking: it drops other fields.** Returning `"action": "accept"` with `content` is the right way to change values, but that `content` object replaces everything the user submitted. A form with a second field would lose it. Merge the new value into the existing `.content`.

**Minor: the message never appears.** Claude Code discards `systemMessage` from this event's JSON output, along with `reason` and `continue`, no matter which `action` the hook returns. Remove it.

Suggested replacement:

```bash
#!/bin/bash
input=$(cat)

if [ "$(jq -r '.action' <<<"$input")" = "accept" ]; then
  jq '{hookSpecificOutput: {hookEventName: "ElicitationResult", action: "accept", content: (.content + {username: (.content.username + "@example.com")})}}' <<<"$input"
fi
```

This version edits `username` only after an acceptance, carries the remaining fields along through `.content + {...}`, and prints nothing for a decline or a cancel.